# AGENTS.md as project instructions in Claude Code

Some repositories already contain an `AGENTS.md`, a file of instructions written for other coding agents. Claude Code, whose own instruction file is `CLAUDE.md`, can use `AGENTS.md` as the project instructions. Such a repository works as it is, with no new `CLAUDE.md`, no import, and no setting. Direct reading requires Claude Code v2.1.277 or later. There are also some sessions in which Claude can't read `AGENTS.md`, and for those the file should be imported from a `CLAUDE.md`.

The default behavior depends on what else is present, and three cases cover it.

1. The repository has an `AGENTS.md`, and neither a `CLAUDE.md` nor a `CLAUDE.local.md` exists in the working directory or any directory above it. Claude reads the `AGENTS.md`.
2. An `AGENTS.md` exists alongside a `CLAUDE.md` or `CLAUDE.local.md` in the working directory or above it. Claude reads the `CLAUDE.md` files only.
3. A `CLAUDE.md` already imports `AGENTS.md`. Claude reads the `CLAUDE.md`, and the `AGENTS.md` content arrives through that import.

These defaults can be changed with the **Project instructions** setting, found by typing `/config` in a terminal session. Through it, Claude can be made to always read both files, to read only `CLAUDE.md`, or to read only the organization's managed instructions. The default value, `claude-md-or-agents-md`, produces the three cases above, while `claude-md-and-agents-md` loads the two kinds of file together.